**I've been assuming every hook in the `enterprise-devops` example plugin just runs a shell script. Is that the only kind?**

No, there are two kinds. The `hooks/hooks.json` of `enterprise-devops`, the advanced Claude Code plugin example in the plugin-structure skill of Anthropic's plugin-dev plugin, uses both `"type": "command"` and `"type": "prompt"`. A command hook has a `command` field that runs a shell script. A prompt hook has a `prompt` field containing natural-language evaluation instructions. Whichever type it is, each hook in the example sets its own `timeout` value. One of each, taken from the file:

```json
{
  "type": "command",
  "command": "bash ${CLAUDE_PLUGIN_ROOT}/hooks/scripts/security/scan-secrets.sh",
  "timeout": 30
}
```

```json
{
  "type": "prompt",
  "prompt": "Evaluate if this bash command is safe for production environment. Check for destructive operations, missing safeguards, and potential security issues. Commands should be idempotent and reversible.",
  "timeout": 20
}
```